**Q: I use Claude Code through my personal Max subscription. Since it's a developer tool, do the commercial training terms cover me?**

They don't. What matters here is the plan behind the account. Claude Free, Pro and Max are consumer products, and Claude Code used from an account on one of those plans falls under Anthropic's consumer article on model training.

Anthropic describes training practices for commercial products, such as Claude for Work and the Anthropic API, in a separate article in its Privacy Center. Statements made there about commercial chats and coding sessions should not be read as describing your Max account. For your setup, look up the consumer version on how personal data is used in model training.